A translation agency wrote its own function finder for an assistant on `claude-sonnet-5-6`. Unsure how to reply when Claude calls the finder, the developer plans to imitate a block seen in another project's logs, one with the type `tool_search_tool_result`.

That shape is the wrong model to copy. It is the server-side format used internally by Anthropic's built-in tool search tool on the Claude API. A custom client-side tool search always returns a standard `tool_result` whose content array holds `tool_reference` blocks, which are pointers to tools by name:

```json
{
  "type": "tool_result",
  "tool_use_id": "toolu_your_tool_id",
  "content": [
    { "type": "tool_reference", "tool_name": "assign_proofreader" }
  ]
}
```

The reply carries a name, not a schema, so every referenced tool needs a definition in the top-level `tools` parameter. Those definitions normally set `defer_loading: true`, which holds them out of the context window until discovered. A reference without a definition causes a 400 error.